The `medium` effort level, one of the per-request effort settings on Claude Platform, matched the accuracy of the default effort with Claude Fable 5 in Anthropic's tests while costing about 70% to 87% as much. The tests were WideSearch, DeepWideSearch, BrowseComp and GDPval. On none of those four did Claude Fable 5's default effort buy a measurable gain over `medium`.